The Domains list on the Claude Console Security page holds the email domains used for organization discovery, the feature that lets people find and join an organization when signing up with a business email address. The organization owner's domain appears on this list automatically. Admins configure additional allowed domains by adding them with "Add domain", verifying them, and toggling Discoverable on. Organization discovery requires that single sign-on (SSO) be off.